**Q: I have my Stripe restricted key ready. Where do I click to get it into Claude Tag?**

A: Start at **Organization settings > Claude Tag > Claude's connectors** (https://claude.ai/admin-settings/claude-tag?access=connectors), then:

1. Click **Add**.
2. Select **Stripe**.
3. Fill in the connect form. Your key goes in **Claude's secret key**, and **Allowed websites** is preset to `api.stripe.com`.
4. Click **Connect** to save the connector.

Pause before the last step if this is the first Stripe credential added from that tab, because it turns on in every workspace and channel as soon as you save. If you want narrower reach, check where a new connector applies before you click **Connect**.